Used-car dealers upload inspection sheets to a listing generator, which places each vehicle's sheet at the very start of a Claude API request and a short writing instruction after it. Hoping to save money, the developer switched on caching for every call, and costs did not fall.

Prompt caching reuses a prefix, the identical opening portion that several requests share. These requests share none: when the first 1K tokens differ every time, no later call can match what an earlier one stored. Adding `"cache_control": {"type": "ephemeral"}` then pays the cache-write premium on each request with zero reads, so the marker should be removed and caching left off.

Caching suits a different shape, in which many requests open with a large fixed preamble such as few-shot examples or instructions. There the breakpoint goes at the end of the shared portion, before the varying content.